**Q: Context overflow on the Claude API: always an error?**

No. There are two cases, and they are handled differently.

1. **The input alone is larger than the context window.** Every model rejects the request with a 400 `invalid_request_error` ("prompt is too long").
2. **The input fits, but input tokens plus `max_tokens` exceed the window.** Claude 4.5 models and newer accept the request, and if generation reaches the limit, it stops with `stop_reason: "model_context_window_exceeded"`. Earlier models return a validation error by default, and the `model-context-window-exceeded-2025-08-26` beta header opts them in to the newer behavior.

So a 150k-token prompt with a `max_tokens` that pushes the sum past a 200k window is accepted on a Claude 4.5 model, while a 250k-token prompt is refused.